A newly hired IP counsel installs the ip-legal plugin from Anthropic's claude-for-legal repository and immediately tries to review a copycat complaint. He wonders why the infringement-triage skill points him to a setup step before doing any analysis.

The skill's first instruction tells Claude to read the practice profile, the file that records the team's enforcement posture, portfolio and approval matrix:

```
~/.claude/plugins/config/claude-for-legal/ip-legal/CLAUDE.md
```

If that file still contains `[PLACEHOLDER]`, the profile has not been filled in. The skill then tells Claude to stop and direct the user to the interview that writes it:

```
/ip-legal:cold-start-interview
```

The profile is how the plugin tailors posture, jurisdictions and approval chain to a particular practice. The skill also offers a second path: saying "provisional" runs the triage against generic defaults, with the output tagged `[PROVISIONAL]`.